**Single quotes around a heredoc delimiter**

Writing the delimiter as `<<'YAML'` turns off shell expansion for the lines that follow, so the `ant` CLI receives the body as typed. Use this form whenever a heredoc, a block of inline stdin text, carries a Claude API request. A closing `YAML` line ends it. This beta command creates an agent:

```sh
ant beta:agents create <<'YAML'
name: Research Agent
model: claude-opus-5-6
system: |
  You are a research assistant. Cite sources for every claim.
tools:
  - type: agent_toolset_20260401
    default_config: {permission_policy: {type: auto}}
    configs:   # a research agent needs the web; otherwise set both to false
      - {name: web_fetch, enabled: true}
      - {name: web_search, enabled: true}
YAML
```